`freshness` and `normalizations` are two keys of `pulse_model.json` in the morning-plant-pulse skill of Claude for Manufacturing. A gap recorded in `freshness` becomes the first row of the page's freshness banner. A day whose MES (manufacturing execution system) output has fewer shifts than most days is also a gap and is not a complete plant day. `future_timestamps` makes the affected source's dates untrusted. `normalizations` lists matched spellings with a `status`: `approved` rules are used as they stand and never re-proposed, while all others are "proposed, awaiting approval" and their rows are provisional.